A Model Context Protocol (MCP) client is expected, at the **SHOULD** level, to state its identity on every request it sends; the exception is a client specifically configured to leave it out. Sending identity became optional through PR #3002, a specification change that came after the stateless proposal SEP-2575 became Final. The value travels as request metadata in `_meta` under the name `io.modelcontextprotocol/clientInfo`. Up-to-date requirements are in the current specification at modelcontextprotocol.io/specification.